**Risk metrics, rebalancing and committee decks from Claude**

Someone who reviews a portfolio may need an analytics workbook, measures of risk, tools for rebalancing, and slides to bring to an investment committee. Claude Skills can produce these deliverables as files. For a demonstration in Python, the Claude Cookbook offers its financial applications notebook from October 15, 2025, where this material forms the Portfolio Analysis Workflow. It assumes that Notebook 1, "Introduction to Skills", is already completed and that an Anthropic API key is configured.